Daniel builds an internal helper for a warehouse operations team with the Python Claude Agent SDK. Staff keep forgetting to say which site and shift they're asking about, so he has been gluing that information onto the prompt string by hand in several places in his code.

The `UserPromptSubmit` hook gives him one place to do it. A hook is a callback function that the SDK runs on an agent event. This one fires when a prompt is submitted, and it can inject additional context into prompts. Both the Python and TypeScript SDKs support it, and Daniel registers it under the `"UserPromptSubmit"` key of `hooks` in `ClaudeAgentOptions`.

One detail affects how he writes the callback: the event also fires for a turn that Claude Code starts on its own. He shouldn't assume that every firing comes from a person typing.